Hiro, a lab technician, received a list of forty gene names from his supervisor. He has been opening one browser tab per gene to see what each protein does, then more tabs to find recent papers and preprints.

Two Claude Science plugins match this job, both in the **Claude Science: Life sciences** set. The Gene and protein lookup plugin covers Alliance of Genome Resources, Antibody Registry, Ensembl, Ensembl BioMart, Europe PMC, Human Protein Atlas, InterPro, MyGene.info, Ontology Lookup Service, QuickGO, and UniProt. It is the one for the gene list itself.

The Biomedical literature plugin covers PubMed and bioRxiv, so it handles the search for papers. One detail helps Hiro choose: Europe PMC belongs to Gene and protein lookup, not to Biomedical literature.